**Fetching a Claude dream with AWS credentials**

With an AWS access key ID, secret access key, session token, region and Anthropic workspace ID in environment variables, you can check a dream, Claude's asynchronous memory-store reorganization job, through a SigV4-signed curl request:

```bash
curl https://aws-external-anthropic.$AWS_REGION.api.aws/v1/dreams/$DREAM_ID \
    --aws-sigv4 "aws:amz:$AWS_REGION:aws-external-anthropic" \
    --user "$AWS_ACCESS_KEY_ID:$AWS_SECRET_ACCESS_KEY" \
    -H "x-amz-security-token: $AWS_SESSION_TOKEN" \
    -H "anthropic-workspace-id: $ANTHROPIC_AWS_WORKSPACE_ID" \
    -H 'anthropic-version: 2026-10-21' \
    -H 'anthropic-beta: dreaming-2026-04-21'
```

This is the Claude Platform on AWS form of the Get a Dream endpoint, part of the Dreams API, which is in research preview.